# How to draft a patent application in Solve Intelligence

Solve Intelligence is a patent platform whose chat assistant runs on Claude. These steps follow the drafting process described in Anthropic's case study of the company.

1. **Bring the material you already have.** Interview notes or a recording of a client call are suitable starting points. Claude takes the material in whole.
2. **Leave technical content in its current form.** The assistant uses specialized tools for figures, chemical structures and sequence listings, so there is no need to reformat before you begin.
3. **Express your drafting preferences.** The product offers four means: templates, prompt libraries, project instructions and custom skills. Claude follows them at every step, so the draft comes back matching the style of the attorney and the firm.
4. **Build the application in conversation.** Claude develops the draft together with you, and drafting becomes a conversation with the assistant.

**Why step 3 exists.** Good attorneys draft the same patent differently, which the case study calls the harder problem. Angel Wang, Partnerships Lead at Solve Intelligence, explained: "Two excellent attorneys can look at the same invention and make very different choices about claim scope, drafting style, level of detail, or how aggressively to distinguish the prior art." The company built that judgment into the product through the features in step 3.

**What customers have reported.** Beyond efficiency gains, customers describe improvements in quality: better translations, fewer miscommunications and often stronger drafts. The reason given is that the assistant works from a much richer body of context.